`phases` is a field on the `workflow_run.created` event in Claude Managed Agents (beta), the event that announces a dynamic workflow run in a multiagent session. It lists the phases that the workflow declares. Every entry has three fields: `id`, `name` and `description`. The list can be empty.